A museum's IT lead, an Owner on a Claude Team plan, is adding the collection catalog's remote MCP (Model Context Protocol) server for staff. He wants people to log in only at the moment the server demands it, rather than before their first use.

In Claude's **Add custom connector** dialog, two choices bear on this. **OAuth**, labeled **Sign in now** in some forms of the dialog, makes each user go through the server's OAuth flow before using the connector. **Sign in when needed** has Claude connect without credentials and prompt users to sign in when the server asks. The second one fits his goal.

If his dialog doesn't list **Sign in when needed** among the choices, he chooses **OAuth**, opens the three-dot menu under **Other options**, and turns it on there.